**Q: Why is `offline_access` in Claude Desktop's authorization request? I never put it in our MCP server's scopes.**

Claude Desktop adds it for managed MCP servers so that the authorization server issues a refresh token. It does this when both of these conditions hold:

* The authorization request carries a scope.
* The authorization server's metadata lists `offline_access`.

As the administrator, you change the scopes with two keys on the server's entry: `oauth.scope` and `oauth.appendOfflineAccess`. Plan for one side effect when you edit the first of them, because users have to sign in to the server again after `oauth.scope` changes.